**Giving one slow server more time**

The reporting server at Lena's insurance brokerage needs several minutes to build a quarterly summary, and Claude Desktop stops waiting before the call returns. The other MCP servers answer quickly, so she wants a longer wait for this one only.

Claude Desktop v4.29.0 (2026-10-27) added `toolTimeoutSec` to local and remote entries of the managed `managedMcpServers` key. It is the number of seconds that Claude waits for one tool call to that server, from 5 to 3,600. For that server it is used in place of `mcpToolTimeoutSec`. To allow ten minutes, Lena adds this member to the reporting server's entry:

```json
"toolTimeoutSec": 600
```

The value covers a single tool call, and one hour is the longest wait she can set.